**Query tags: printing each search passage once for Claude**

Query tagging is the format recommended when a single search result given to Claude holds one list per sub-query and the same passage shows up in several lists. Each passage is printed once and tagged with the queries that returned it. The label by which the model cites the passage is kept. The change applies to new results; those from earlier turns in the conversation stay as they are. When repeats make up a small share of input tokens, the work can be skipped.